The Model Context Protocol (MCP) community wants as much transparency and participation as possible, so communication is public by default; it also needs to shield security and personal matters, so privacy is allowed when necessary. Searchable, organized discussion comes from keeping channels separate, and decisions stay preserved and easy to discover because documenting them is required. These four points, weighing openness against practicality, are the rationale of SEP-994, created on 2025-07-17.